**50% less screening, 30–40% time saved, 2x conversion**

A 50% reduction in manual screening effort, 30–40% time savings on onboarding workflows and a doubling (2x) of candidate conversion rates with AI-enabled workflows appear together in one Anthropic customer case study. The figures are reported as results achieved with Claude, and the company behind them is Fountain, the frontline workforce management platform.